**How to bring documents in and find them again with PaperOffice and Claude**

PaperOffice, which bills itself as "the headless DMS for Claude" (DMS meaning document management system), offers a plugin built for companies. It lets Claude search, read, extract, approve, send for signing and archive documents in your own PaperOffice account. These steps follow the capabilities PaperOffice describes.

1. **Add the plugin.** Its Claude marketplace page is claude.com/marketplace/plugins/paperoffice, which has an "Add to Claude" link.

2. **Connect your company account.** According to PaperOffice, the sign-in uses OAuth, an authorization protocol, and Claude acts only as you. Your current permissions and workspace rules set what it can reach.

3. **Import and classify.** Ask Claude to import documents and classify them. Managing document versions is also among the plugin's functions.

4. **Run text recognition.** PaperOffice's AI-OCR, its AI-based optical character recognition, can be applied to print, tables and handwriting.

5. **Search by content.** Describe what the document says. The plugin searches on full text, OCR, meaning and entities, and scans are included.

6. **Read the values.** Claude can read both the text and the extracted fields of a document, and each value is tied to its place in the original.

Some of these steps only look at documents while others change them. PaperOffice labels each tool as read-only, writing, or deleting and sending, so that changes can require your confirmation.